The per-person chart in a publishing house's team portal has two stacked bars, one for conversation and one for hands-on work. In late November, volume slides between the bars although the editors' habits look unchanged.

That chart reads `chat_cowork_unified_metrics` from List User Activity in the Claude Enterprise Analytics API. With the session counting change of November 20, 2026, which reached chats gradually, a chat's messages counted in the `chat` object before the session started and in the `sessions` object after. A session starts the first time on a UTC day that Claude successfully runs a Bash command, creates a file, or edits a file. So `message_count` could be higher or lower in each object.

In most chats, `connectors_used_count` and `distinct_connectors_used_count` split the same way. Summing both objects does not restore the old connector figures, because each total could also be higher or lower.